`SKILL.md` is the file that defines a skill, a reusable bundle of instructions and supporting files. For skills that Claude Managed Agents (beta) discovers in a GitHub repository mounted on a session, the agent is given three things about each one: its name, its description, and its path in the sandbox. Once a task matches a skill, the agent reads that skill's `SKILL.md`, including any scripts and resources shipped with the skill.